Tomasz keeps the books for his family's print shop. Before he agrees to link the shop's order system to Claude, he wants to know whether it will add a running expense.

In Anthropic's Small Business plugin, the build-connector skill treats building a Zapier connection while saying nothing about cost as the bad pattern. Zapier bills per task, and the skill says an owner who finds an unexpected monthly charge rightly blames the integration. Its good example gives the numbers first:

```
This runs through Zapier — about 40 tasks a day at your volume, which is
their USD 30 tier. Fine if it's worth it, but worth knowing first.
```

Those figures belong to the example. The pattern Claude follows is to estimate the daily task count at the owner's own volume, name the Zapier price tier it falls into, and say so up front.